The team behind a hotel booking assistant inserts fresh instructions into the chat whenever a guest moves from searching for rooms to changing a reservation. The prototype ran on the Claude API. Now it is moving to Amazon Bedrock, where the team's existing wrapper calls the Converse API.

That wrapper cannot carry the design over. The feature in use is mid-conversation system messages, meaning system messages placed partway through a conversation, and Bedrock's Converse API accepts none of them.

Bedrock's InvokeModel API does accept them, but on fewer models than other platforms do. ARN-versioned models are excluded there, and so are the older Claude Mythos models. The team therefore has two checks to make: move these requests off Converse, and, if InvokeModel is the replacement, confirm that the chosen model is neither ARN-versioned nor an older Mythos model.